**Q: What's the riskiest part of the root cause skill in Claude for Manufacturing?**

Time alignment, meaning getting events from different plant systems onto one correct timeline. The time-alignment reference of the `root-cause-capa` skill, part of Anthropic's Claude for Manufacturing plugin, calls it the highest-risk failure mode in that skill. It also ranks it, alongside shift boundaries, as the highest-risk correctness issue in the whole plugin.

The reasoning has two parts. Getting the timeline right is most of the work in a root cause investigation. Getting it wrong produces what the reference calls a "spurious correlation stated confidently", and it judges that outcome worse than producing nothing.